# Where the spans of a Claude Managed Agents session come from

An OpenTelemetry span is one timed step with a name, a kind, a status and attributes, and a trace is the tree of spans sharing a trace ID. A Claude Managed Agents session produces spans from three authors. Claude's OpenTelemetry tracing is in beta, so span names and attributes can change between versions.

**The Claude API.** The agent loop of a session runs on Anthropic's infrastructure, inside an environment, the container in which the agent's tools execute. Since that work never happens in your process, the turn, model-request and toolset-tool spans are API spans. They are available on the Claude API only and reach your backend through a destination (an OTLP HTTPS endpoint and auth header) registered in the Console.

**The Claude SDK.** Every Sessions API request gets one CLIENT span, for example `anthropic.sessions.create`, `anthropic.sessions.events.stream` or `anthropic.sessions.events.send`. Each request carries a `traceparent` header, which pulls the API's turn spans into your application's trace. The API hangs a turn under the request that started it. A session created with `initial_events` has its first `anthropic.session.turn` under `anthropic.sessions.create`; otherwise that turn sits under the first `sessions.events.send`.

**Your code.** A custom tool that you run locally has only the span you create. This Python pattern copies the SDK's attribute convention, with `call` being the `agent.custom_tool_use` event and `tracer` your OpenTelemetry tracer:

```python
with tracer.start_as_current_span(
    f"run_tool {call.name}",
    attributes={
        "gen_ai.operation.name": "execute_tool",
        "gen_ai.tool.name": call.name,
        "gen_ai.tool.call.id": call.id,
        "anthropic.session.id": session.id,
    },
):
    output = get_latest_version(**call.input)
```